**Pulling a page as it stands now**

Every Monday, an operations coordinator named Wei wants a fresh copy of a planning page that her team keeps editing with Claude. Older versions do not interest her, and she would like to avoid looking up a version identifier each time.

Anthropic's Compliance API has an endpoint for this, Download Code Artifact Content. An Artifact is a page, site or document made with a Claude product, and the request path needs only its ID:

```
GET /v1/compliance/apps/code/artifacts/{artifact_id}/content
```

The endpoint streams the Artifact's current content as the response body. Delivery is in chunks with no `Content-Length` header, so Wei's weekly job should keep reading until the stream finishes instead of waiting for a stated size. If she ever needs a specific version, the separate path ending in `/versions/{version_id}` serves that purpose.